Starting a new meal-delivery support assistant on the Claude API, a developer wants a credential that isn't attached to any one teammate. In the Claude Console's key creation dialog she sees **Not linked** under **Linked account**, and it sounds like exactly what she had in mind.

That option is the wrong one for this project. **Linked account** sets who a Developer API key (the secret that lets code call Claude) acts as, and **Not linked** produces a legacy workspace key. Legacy workspace keys should not be used for new integrations, and her assistant is a new integration.

Two other choices remain. Selecting a service account gives a service account key, though only organization admins can pick one. Selecting her own name, marked **(you)**, gives a personal key. Since she wants a key that doesn't act as a teammate, she asks an admin for a service account key.